**Which languages and Claude models have published multilingual benchmark scores?**

Anthropic reports zero-shot Global-MMLU scores for four models: Claude Fable 5.2, Claude Opus 5.6, Claude Sonnet 5.6 and Claude Haiku 5.5. Global-MMLU extends the MMLU test set to 42 languages, but the published results cover English plus 14 others: Spanish, Portuguese (Brazil), Italian, French, Indonesian, German, Arabic, Chinese (Simplified), Korean, Japanese, Hindi, Bengali, Swahili and Yoruba.

English serves as the reference point, since each score is a percentage of the model's own English result. The list shows what was reported and is not a limit on support: multilingual support is available on every Claude model, and Claude is capable in many languages outside these 14.